Budget enters a Claude API latency test as soon as a setting makes the model spend more. If one tested configuration adds cost to every task, that addition counts against the cost limit, whatever it does to the seconds. An effort level above the Claude model's default is such a configuration. It still gets tested next to the lower levels, provided the model accepts it with the `thinking` setting in use, and its added cost per task is part of the result.